**Design note: what goes on the agent and what goes on the session in Managed Agents**

A team running repository reviews on Claude Managed Agents has to place each setting either on the agent, the shared and versioned configuration, or on the session, the individual run. This note records the split, using the TypeScript SDK's `client.beta` calls.

**On the agent.** Tool policy is shared by all reviews, so it lives in the agent's `tools` array. The reviews have no use for web lookups, so two `configs` entries disable those tools, while `default_config` sets the permission policy:

```ts
tools: [
  {
    type: "agent_toolset_20260401",
    default_config: { permission_policy: { type: "auto" } },
    configs: [
      { name: "web_fetch", enabled: false },
      { name: "web_search", enabled: false },
    ],
  },
],
```

**On the session.** Four optional parameters vary per run or exist only here:

- `vault_ids` lists `vlt_*` IDs. They bring auto-refreshing MCP credentials and `environment_variable` secrets whose values are substituted at egress.
- `initial_events` carries the review request. The events are handled in list order, which saves a separate call for the first send.
- `async_tools: { type: "enabled" }` is set on each new session, since it is off by default and can be set only at creation. The agent then keeps working and reading messages during tool calls, and the client's way of answering those calls must account for it.
- `title` names the run in logs and dashboards, and `metadata` stores the team's own key-value pairs.

**Exceptions.** A review that needs a different `model`, `system`, `tools`, `mcp_servers` or `skills` passes `agent: {type: "agent_with_overrides", id, version?, ...}`. The override affects only that session, and `version` is optional.